**Seven platform features with a ZDR-only rating**

The advisor tool, browser use tool, thinking titles, threshold compaction, tool search tool, web fetch tool and cache diagnostics form one group in the Claude Messages API. Each is eligible for zero data retention (ZDR), both Legacy ZDR and the beta Enterprise Frontier Safeguards (EFS) ZDR, and none is HIPAA eligible. Two members carry conditions. Web fetch at `web_fetch_20260209` or later qualifies only with dynamic filtering turned off. Cache diagnostics is rated "Yes (qualified)", meaning a bounded technical artifact is retained briefly while prompts and outputs are not stored.